`system.message`, which appends system context in Claude Managed Agents, is restricted while tool events are pending. A session that is idle with `stop_reason: requires_action` is blocked on `user.custom_tool_result` or `user.tool_confirmation`. In that state the event is accepted only when it trails a tool result event in the same request. Sent alone or alongside a `user.message`, it is rejected until the pending tool events are resolved. Async tools add an exception: with them, `system.message` can also follow a `user.message` in the same request.